**Q: Can't the customer simply pick their other Claude organization on the approval page while the current link stays live?**

Not while linked. Until the unlink, the Linked billing approval page offers only the organization that's already linked. To bill a different organization of theirs, unlink the customer, then send them to approve again with the same user profile and the same scope.

Expect a gap: requests that bill the customer are refused from the unlink until you exchange the code of the approval for the other organization. Begin only when someone with the Admin or Billing role in that organization is ready to approve. Linked billing is part of Claude Platform OAuth, a beta that can change and might not suit production use.